Priya is organizing her parents' anniversary dinner and needs an invitation by Friday. A blank page intimidates her, and she would rather adjust a ready-made layout with her own wording, a family picture and the couple's favorite colors.

Creating and customizing designs is one of the key capabilities in the marketplace listing for Adobe for Claude, the plugin that brings Adobe capabilities into a Claude conversation. The listing says it finds templates for marketing materials, proposals, invitations, and more, so an invitation is a named case. Once Priya has a template, she can personalize the text, replace and resize images, and change colors. She can also refine the design in a live editor. In practice she describes the invitation she wants, picks a template, swaps in the family picture, and sets the wording and colors.